**A forum answer that predates the current format**

Building a quiz bot for an astronomy club, a developer wants Claude to use tools on a remote server and finds this snippet in an old forum reply:

```json
{
  "type": "url",
  "url": "https://mcp.example.com/sse",
  "name": "example-mcp",
  "authorization_token": "YOUR_TOKEN",
  "tool_configuration": {
    "enabled": true,
    "allowed_tools": ["tool1", "tool2"]
  }
}
```

It is an `mcp_servers` entry for the MCP connector, the beta Messages API feature that reaches remote Model Context Protocol (MCP) servers. The nested `tool_configuration` object dates it: tool settings sat inside the server definition under the beta header `mcp-client-2025-04-04`, and that version is deprecated.

Code in this shape should be migrated to `mcp-client-2025-11-20`. There, the server entry holds only the connection details, while tool settings move to an MCPToolset, an object with `"type": "mcp_toolset"` in the request's `tools` array. The quiz bot should start from that newer layout.